**Identifying a tool call's toolset family in the Claude Messages API**

For a tool_use by a member of a toolset, the Claude Messages API reports the toolset family in `toolset_name`. This string is optional, is limited to between 1 and 64 characters, and follows the pattern `^[a-zA-Z0-9_-]+$`. It sits alongside a non-empty `name`, an `id`, a map called `input`, the type value `"tool_use"`, and a `caller` whose default is `{"type":"direct"}`. The object with this set of fields is the generic `ToolUseBlock`.

```
type: "tool_use"
id: string
input: map[unknown]
name: string
toolset_name: optional string or null
```